Of the three curl examples that create an external key config through the beta Create External Key endpoint, one names a workspace in its headers. The requests to `api.anthropic.com` and to Google Cloud (Anthropic managed) at `claude.googleapis.com` carry no such header. The request to Claude Platform on AWS does, passing the ID stored in `$ANTHROPIC_AWS_WORKSPACE_ID`:

```bash
-H "anthropic-workspace-id: $ANTHROPIC_AWS_WORKSPACE_ID"
```

The header that holds this workspace ID is `anthropic-workspace-id`.